**What to gather before registering an S3 bucket with the Claude API**

Registering an Amazon S3 bucket as External Storage calls for three pieces of information: the owning AWS account's 12-digit ID, the name of the bucket, and the AWS region it is in. The region matters beyond registration, since activation fails for a region where Anthropic can't use buckets. These values go into `account_id`, `bucket_name` and `region`, next to `type: "aws"`, inside the `provider_config` of the Claude API's beta call `POST /v1/organizations/external_storage` (`anthropic-beta: efs-2026-10-01`).

```json
{"provider_config": {"account_id": "111122223333", "bucket_name": "acme-inference-data", "region": "us-east-1", "type": "aws"}}
```